Before pulling guidance out of a successful response from the Claude Messages API's beta advisor tool, code has to know which field holds it. Some advisor models (the ones an executor model consults) return plaintext in `text`, and others return encrypted data in `encrypted_content`. The discriminator is `content.type` on the `advisor_tool_result` block: `advisor_result` for plaintext, `advisor_redacted_result` for encrypted. In Python, with the block as a dictionary:

```python
content = block["content"]
if content["type"] == "advisor_result":
    print(content["text"])
elif content["type"] == "advisor_redacted_result":
    print("Advice is encrypted")
```